The shared Discord server at https://discord.gg/modelcontextprotocol is where technical governance of the Model Context Protocol (MCP) is facilitated for all maintainers. A maintainer group is free to choose additional communication channels. However, every decision and the discussion that supports it must be recorded and made transparently available on the Discord server.